Chiamaka, a data analyst who uses Zsh, wants one short command that starts Claude Code with her work account while plain `claude` stays on her personal one.

A shell alias around `CLAUDE_CONFIG_DIR` does it. That environment variable selects the configuration directory, and each directory has its own settings, session history, and claude.ai login or API key. She adds this line to `~/.zshrc`; Bash users put it in `~/.bashrc`:

```bash
alias claude-work='CLAUDE_CONFIG_DIR=~/.claude-work claude'
```

She opens a new terminal and runs `claude-work`. On that first run, Claude Code walks her through login and setup for the new directory, and she signs in with her work account. The alias wouldn't separate two Claude Console sign-ins without an API key, since Claude Code stores those outside the configuration directory.